**Q: I'm already on a bundle's page in Claude Tag. Can I point it at all our `inc-` channels from here, and will that cover every Slack workspace?**

You can create the channel rule (a bundle attached by channel-name pattern) from that page if you're an Owner, but it covers one workspace only. Under **Where it applies**, select **Add place** and type the pattern, such as `inc-*`, under **Where**. Select the **Create channel group** option for that pattern. If you have more than one workspace, choose it under **Applies to**, then select **Add**. The rule saves at once.

For a rule across all workspaces, use **Add a channel rule…** on the **Channels** tab, where **Applies to** lets you choose all workspaces.